**The `state` of an attestation**

`state` tells whether an attestation in the Claude Compliance API's security posture response is still in effect. It needs checking, because attestations are returned even after they lapse. Only `in_force` means in effect. `check_passing` means the automatic check passes. `review_due` means the end date, also called the review date, has come. `setting_changed` means the automatic check fails, either on a different value from the one whose risk was accepted or after the accepted risk was recorded as ended. The API does not send null, and an unknown value should be read as not in effect.